**What's the very first thing to verify when a Zoom meeting integration on Android breaks?**

According to the Meeting SDK Android preflight runbook in the partner-built Zoom plugin for Claude (repository anthropics/knowledge-work-plugins), the first check is the integration surface, meaning the route by which the app connects to Zoom. Confirm that the app is a Meeting SDK embed path for Android and is not one that uses only the REST `join_url`. The same check carries a note about wrapper platforms, which the runbook lists as Web, React Native and Electron: these require extra runtime and bridge checks.